**Core types of Multi Round-Trip Requests**

Multi Round-Trip Requests (MRTR), the Model Context Protocol (MCP) 2026-07-28 pattern through which a server obtains extra input while handling a client request, is implemented with three core types:

- `InputRequests` holds the server's requests to the client.
- `InputResponses` holds the client's answers to those requests.
- `InputRequiredResult` is the result signaling that more input is needed before the request can be completed.